# Briefing for a platform team: three independent gates on Claude web search

Whether a web search request works as intended depends on the model, the hosting platform and the caller setting. Each is checked separately.

## Gate one: the model

The Models API reports support per model in `capabilities.server_tools.web_search.supported`, which an application can read ahead of a request. Supported Sonnet models are `claude-sonnet-4-6`, `claude-sonnet-5`, `claude-sonnet-5-5` and `claude-sonnet-5-6`. For Opus the list is `claude-opus-4-5-20251101`, `claude-opus-4-6`, `claude-opus-4-7`, `claude-opus-4-8`, `claude-opus-5`, `claude-opus-5-5` and `claude-opus-5-6`. Haiku contributes `claude-haiku-4-5-20251001` and `claude-haiku-5-5`.

## Gate two: the platform

The tool has stable status on the Claude API, Claude Platform on AWS, Microsoft Foundry, and both the Anthropic-managed and Google-managed forms of Claude Models on Google Cloud. The versions on offer differ. The Google-managed and Microsoft Foundry listings cover only the basic `web_search_20250305`. Dynamic filtering, in which Claude runs code to narrow results before they reach its context window, is available on the Claude API, Claude Platform on AWS, Anthropic-managed Google Cloud, and Foundry deployments hosted on Anthropic.

## Gate three: the caller

On `web_search_20260209` and later, dynamic filtering is the default. Adding one field to the Messages API tool entry switches it off, so that Claude invokes search directly:

```json
{"type": "web_search_20260209", "name": "web_search", "allowed_callers": ["direct"]}
```

This field bears on data retention. Web search as a feature is eligible for Zero Data Retention (ZDR), subject to restrictions on Covered Models. The filtering versions are excluded by default from Legacy ZDR, EFS ZDR and HIPAA readiness specifically because they use dynamic filtering.